**Distributing a local MCP server through the directory**

A developer with a local MCP server can still reach Claude users through Anthropic's directory by putting the server inside a plugin bundle. The MCP connector type doesn't fit, since it covers a remote server submitted by URL. Packaging the local server as a desktop extension, known as MCPB, won't work either: those listings are deprecated, and the directory has stopped accepting them.